The Activity Feed for Claude Tag includes an event for repository changes on a Bundle. A Bundle gives Claude access to GitHub repositories in Slack through two lists, one for write access and one for read-only access. A change to those repositories records the event. The lists can be updated with the Claude Tag API, which is in beta and available only to Claude Enterprise organizations.